`parallel` is the sample Python function for parallelization in the December 2024 Claude Cookbook notebook "Basic workflows". It applies one prompt to many inputs concurrently and returns a list of results. The `n_workers` parameter sets the number of workers and defaults to 3. `llm_call` is the notebook's helper for making an LLM call.

```python
def parallel(prompt: str, inputs: list[str], n_workers: int = 3) -> list[str]:
    """Process multiple inputs concurrently with the same prompt."""
    with ThreadPoolExecutor(max_workers=n_workers) as executor:
        futures = [executor.submit(llm_call, f"{prompt}\nInput: {x}") for x in inputs]
        return [f.result() for f in futures]
```

The function is a demonstration, not production code.